**The Anthropic account team and self-hosted Claude Managed Agents**

Your Anthropic account team is the contact for requesting access to self-hosted Claude Managed Agents. A request is needed only when you don't belong to a Claude Console organization that already has access. If you are a member of one that does, sign in to the Claude Console at https://platform.claude.com and switch to that organization instead.